**`allowed_invite_domains` (Compliance API settings update)**

`allowed_invite_domains` is the `type` of an entry in the `updates` array of a `ClaudeOrganizationSettingsUpdated` activity, which `GET /v1/compliance/activities` returns. It records that the organization's allowed invite domains setting was changed. Both `current_value` and `previous_value` are optional, and each is an array of strings or null.

```json
{
  "type": "allowed_invite_domains",
  "current_value": ["example.com", "example.org"],
  "previous_value": ["example.com"]
}
```